The `User-Agent` header gives Anthropic one way to count usage of self-hosted Claude Managed Agents. It states the server software and version, and the server attaches it to each model call and each request that lists models. Counting works where the header arrives at Anthropic, as it does on Claude API and Microsoft Foundry calls. Should a proxy remove it, the `cma-server` label in `metadata.user_id` can still serve for counting on calls that reach Anthropic.